Five findings came out of checking the tests for a wedding-planning assistant on the Claude API, and the developer has sorted them by how long each would take to repair. The team lead, who must choose between two prompts, cannot tell which ones threaten that choice.

An eval audit has two severity levels, and the line between them is the effect on conclusions. The top level holds issues likely to make the numbers actively misleading, such as infrastructure errors scored as failures, gold answers derived from a model under comparison, or a noise floor larger than the effect sought. The second level holds issues that add noise or limit generality without flipping conclusions. The developer reorders the report so that the misleading kind leads and the second kind follows, keeping to the handful that matter for the prompt decision.